Samuel reviews internal tools before his team adopts them. He has the first automated bug summary in front of him and needs a way to decide whether it is good enough to leave running.

The summary is `TRIAGE_REPORT.md`, written by the Claude Managed Agent in the Sentry triage quickstart from `anthropics/claude-quickstarts`. The setup checklist in the quickstart's `skill.md` names five things to verify:

1. Searches are constrained to the selected org and project.
2. Top issues are ranked by users affected.
3. The status of Seer, which supplies root-cause analysis (RCA) when available, is explicit.
4. Each top issue is labeled either **Seer RCA** or **Model hypothesis**.
5. No issue state, code or pull request was changed.

The last check reflects the quickstart's design, in which both the Sentry grant and the enabled tools are read-only.